**Do I have to switch thinking on for Claude Mythos 5.1? And if I never set effort, what level do I get?**

Nothing needs switching on. Claude Mythos 5.1 uses adaptive thinking, a mode in which the model decides for itself how much to think, and on this model it is always on. The effort parameter is what steers that decision. On the Claude API, the default effort for Claude Mythos 5.1 is `high`, so that's the level a request gets when you leave the parameter out. Don't assume the same default elsewhere: Claude Opus 5.6 and Claude Sonnet 5.6 default to `medium`.